**Q: Same Terraform config, two places to run it**

*New to this. I apply our Anthropic Terraform configuration from my laptop while testing, and a nightly job applies it too. Should both use the same kind of login?*

No, the two cases call for different credentials on the Claude API. The nightly job counts as automation, so give it Workload Identity Federation, where the job's own identity token is exchanged for an access token under a federation rule. On your laptop you're a person at a terminal, so run `ant auth login` and let the Anthropic Terraform provider use the profile that the login creates. Before you set up either one, check which scope your resources need. Organization resources such as workspaces and service accounts require an organization-level credential.